**Our export job saves its place with a pagination cursor. I figure rotating the Compliance API key invalidates that and we have to page from the beginning again?**

You can keep your place. A Claude Compliance API pagination cursor, the saved marker for your position in a list of results, is scoped to the organization and not to the key that fetched it. Cursors stored ahead of a rotation therefore stay valid once the new Compliance Access Key or Console Admin API key is in use.

In practice, create the replacement key with the same scopes, switch the job over, and let it resume from its stored cursor. After you've verified that it succeeds, delete the old key.